`IZoomVideoSDKVirtualAudioSpeaker` is the virtual speaker interface in the Zoom Video SDK for Windows. Each of its three callbacks receives an `AudioRawData*`, the SDK's raw audio object. They are `onVirtualSpeakerMixedAudioReceived`, `onVirtualSpeakerOneWayAudioReceived` and `onVirtualSpeakerSharedAudioReceived`. Only the one-way callback has a second parameter, an `IZoomVideoSDKUser*`. The Windows API reference in the partner-built Zoom plugin (anthropics/knowledge-work-plugins) gives this declaration.

```cpp
class IZoomVideoSDKVirtualAudioSpeaker {
public:
    virtual void onVirtualSpeakerMixedAudioReceived(AudioRawData* data_) = 0;
    virtual void onVirtualSpeakerOneWayAudioReceived(AudioRawData* data_,
                                                    IZoomVideoSDKUser* pUser) = 0;
    virtual void onVirtualSpeakerSharedAudioReceived(AudioRawData* data_) = 0;
};
```